**The four tool annotation hints in the Ruby MCP SDK**

`read_only_hint`, `destructive_hint`, `idempotent_hint` and `open_world_hint` are the annotation hints that the Ruby Model Context Protocol (MCP) SDK supports for a tool. Annotations are hints that describe a tool's behavior to a host, the application that connects to the server. The `mcp` gem always sends all four. Its defaults mark a tool as destructive and not idempotent, which suits a tool that writes, so a read-only tool should give every hint an explicit value.